Student turnover at a law school clinic has two halves: bringing a new cohort in and moving the old cohort out. In Anthropic's legal-clinic plugin, from the anthropics/claude-for-legal repository, the `/ramp` skill handles the onboarding half. The offboarding half means recording, for every active case, what the next student must know, and it belongs to the skill described as the mirror of `/ramp`, called `/semester-handoff`.